**Q: I've built chat apps where reloaded history looked different from the live stream because two code paths drifted apart. How does the assistant-ui Managed Agents quickstart avoid that?**

It has one code path. In Anthropic's assistant-ui quickstart for Claude Managed Agents, the file `lib/managed-agents/reducer.ts` is a pure function that takes a session's event log and folds it into assistant-ui's message model, an array of type `ThreadMessageLike[]`. That same function runs over stored history when you open an old chat and over the live stream while a chat is running. Since both views come out of the same reducer, an old chat and a running one can never render differently. The README calls this single file the join between the two products.